**Exercise with solution: mapping a renewed attestation**

*Problem.* A Compliance API Security posture activity has type `org_security_control_attestation_updated`, `action` `renewed`, `control` `mdm_chat_required_organization` and `status` `completed`. Its `actor.type` is `user_actor`. Using Anthropic's mapping to the Open Cybersecurity Schema Framework (OCSF), write the attributes that classify the event, describe its entity, and record the schema version, the profile and the actor's type.

*Solution (partial event).*

```json
{
  "class_uid": 3004,
  "category_uid": 3,
  "activity_id": 3,
  "type_uid": 300403,
  "metadata": { "version": "1.6.0", "profiles": ["host"] },
  "entity": {
    "type_id": 99,
    "type": "Security control attestation",
    "uid": "mdm_chat_required_organization",
    "data": { "status": "completed" }
  },
  "unmapped": {
    "action": "renewed",
    "actor": { "type": "user_actor" }
  }
}
```

*Class and entity.* Class `3004` is Entity Management, in category `3` (Identity & Access Management). Its events report an operation performed on a managed entity, which in this case is the organization's attestation for a security control. The entity's `type_id` of `99` means Other, and `entity.type` supplies the fixed label.

*Profile.* An OCSF profile is an optional attribute set. The `host` profile carries `actor`, so it must be listed in `metadata.profiles`. The activity's `actor.type` is stored unchanged at `unmapped.actor.type`.

*Status.* The event does not turn `status` into `status_id`. The value `completed` is what a person stated about the control, not the outcome of a check, so it must not become a pass or fail value.

*Version.* The mapping is written for OCSF 1.6.0, and any other version requires rechecking the attributes. For instance, 1.7.0 keeps the originating identifier in `metadata.original_event_uid` and uses `metadata.uid` for the OCSF event itself, while 1.9.0 deprecates `actor.app_name` in favor of `actor.application`.